Two people on a translation team disagree about which revision of their Claude agent the nightly glossary job uses. Sofia, the team's developer, has been tracking it in a spreadsheet that nobody trusts, and she is about to lift the job's pause anyway.

The job is a Managed Agents deployment, a configured instance of an agent, and the deployment object records which agent it is bound to. When Sofia calls the beta Claude API endpoint `POST /v1/deployments/{deployment_id}/unpause`, the returned `BetaManagedAgentsDeployment` has an `agent` field. In Anthropic's example response, that field references the agent by ID and version:

```json
"agent": {
  "id": "agent_011CZkYpogX7uDKUyvBTophP",
  "type": "agent",
  "version": 1
}
```

The `id` is a string beginning with `agent_`, `type` is `"agent"`, and `version` is a number. Sofia reads `agent.id` and `agent.version` from her own response to settle the question.